A team building a news-digest emailer keeps pytest settings in `pytest.ini`, with an `addopts` line that already holds several flags. They are upgrading to the `anthropic` Python SDK 1.x and need their `httpx`-patching mocks to keep intercepting Claude requests, which now travel through the fork `httpx2`.

The remedy is an early pytest plugin that aliases `httpx` to `httpx2` before the mocks load:

```python
# tests/_alias_httpx.py
import httpx2

httpx2.alias_httpx()
```

It is enabled with the flag `-p tests._alias_httpx`. The team merges that flag into the existing `addopts` value and leaves the other flags there, since replacing the line would drop them.

Migrating the configuration to another file is unnecessary. The `pytest.ini`, `setup.cfg` and `tox.ini` equivalents work the same way as `pyproject.toml`, where the settings are `addopts` and `pythonpath = ["."]` under `[tool.pytest.ini_options]`.